`isSessionStatusIdle()` identifies an idle status event on a Claude Managed Agents stream in the Anthropic Java SDK (beta). A true result alone does not settle whether to leave the loop; the stop reason decides. With `requires_action`, the session is waiting on the client, so streaming continues. Every other stop reason leads to `break`.

```java
for (var event : stream) { // Java SDK 3.3.0+
    if (event.isSessionStatusIdle()) {
        if (!event.asSessionStatusIdle().stopReason().isRequiresAction()) break;
    }
}
```

The `stream` variable comes from `client.beta().sessions().events().streamStreaming(session.id())`.